**If resumes reuse the stopped call's params, my option.WithAPIKey carries over too, right?**

No, request options are an exception. When a message thread (beta) in the Anthropic Go SDK resumes a turn that stopped early, it reuses the params of the call that stopped, including credentials given as params, for that request only. It does not reuse request options, and it does not reuse `FallbackCreditToken` either.

So if your original `Send` used `option.WithAPIKey`, pass `option.WithAPIKey` again on the call that resumes, which is the `Send` with no messages under the `resumption-2026-10-08` beta with `Resumption` enabled. The same applies to any other request option that the first call relied on.